**Running the Claude apps gateway against Bedrock outside US commercial regions**

Three situations call for explicit per-upstream model IDs when the Claude apps gateway uses Amazon Bedrock: a region outside the US, an AWS GovCloud (US) region, and provisioned-throughput ARNs. The upstream's `region:` value names the API endpoint region, while a cross-region inference profile routes requests across its geo (US, EU, APAC). The IDs for those three cases go in a `models:` block in `gateway.yaml`.